**What exactly is a "plugin" in Claude Tag?**

*I keep seeing the word in our Slack admin settings. Is a plugin just another name for an API key or an integration?*

No. In Claude Tag, the second generation of the Claude app in Slack, a plugin is a package of skills. It teaches Claude how to use a specific tool or how to follow a specific process. The piece that holds credentials such as an API key is a connector, which is a separate thing. Anthropic provides plugins for common tools, and your organization can add its own, so a process particular to your team can be packaged as a plugin too.